An insurance-pricing startup lets an orchestrator agent split a modeling job among helper agents, each calling data tools. After the developer turned the model up to its more thorough settings, she kept the small output cap copied from a chatbot project, and she now needs a sensible number to replace it.

On Claude Opus 5 and Claude Opus 4.8, running at `xhigh` or `max` effort calls for a large `max_tokens`. Effort (`output_config.effort` in the Messages API) determines how many tokens the model spends, and at the top two levels it needs room to think and to act across subagents and tool calls. A reasonable first value is 64k tokens, which she can then tune up or down for her workload.

```json
{
  "model": "claude-opus-5",
  "max_tokens": 64000,
  "output_config": {"effort": "xhigh"}
}
```